**Q: I was browsing Anthropic's oncall-kit repo on GitHub and found INC-2029, where staging sat three hours behind main with no alert. Did that really happen to them?**

No. The file `test-fixtures/corpus/threads/INC-2029.md` in anthropics/oncall-kit is a made-up incident thread, and its heading says so: "INC-2029 — 2026-05-09 (FICTIONAL — test fixture)".

In the invented thread, Sam Wu asks at 13:20 why staging is 3 hours behind main. Dan Kovac finds the staging deploy pipeline stuck since 10:14 with nothing alerted, kicks the stuck step, and reports at +49m that staging has caught up. A person noticed the problem because the fictional team had no alert on staging deploy lag, which Dan sums up as "humans were the alarm today."